Noor administers Claude for a university research institute, but the data team controls Snowflake, and she can't create accounts there. Analysts are waiting to ask Claude data questions in Slack.

When someone else administers a service, a Claude Tag admin has two ways to get the credential for a connector (Claude's own account in the tool). Noor can send that person a setup link. Alternatively, she can send this request with the brackets filled in:

```text
Please create a service account in [service] for our Claude agent, scoped to [read-only / the specific project], and send me the credential through [your secrets channel]. It will be used by an org-managed agent, with the credential injected at a network proxy outside the agent's sandbox. Details: https://claude.com/docs/claude-tag/admins/add-connections
```

Read access is recommended for a data warehouse, so Noor picks read-only and names the institute's secrets channel.